**Unrecognized data versus malformed data in the Anthropic C# SDK**

CLAUDE.md, the contributor guide for anthropics/anthropic-sdk-csharp, prescribes different treatment for data the SDK merely does not know and for data that is missing or broken.

| Situation | Expected handling |
|---|---|
| An enum value, block type or field this SDK version does not model | Handle the enumerated cases and pass the rest through untouched |
| A streamed block that arrives complete in `content_block_start` | Pass the whole block through by default |
| API output relayed into a new request | Carry the raw JSON across (`RawData`, `FromRawUnchecked`) |
| An API payload, raw JSON or URI segment that is absent or malformed at runtime | Throw a descriptive `AnthropicInvalidDataException`, not a null reference exception |
| A null reference argument at a public entry point | Throw `ArgumentNullException` |
| A key missing from a keyed lookup | `TryGetX` returns `null`/`false`; `GetX` throws `KeyNotFoundException` via the `Try` variant |

Passing unknown data through matters most in streaming and middleware code, where an exception tears down the caller's response. New block types keep appearing, and `redacted_thinking` blocks and server-tool and MCP tool results already come without deltas. The reverse also occurs, as a thinking block's `signature` appears only in a delta and not on the start block.

Relaying raw data has a concrete reason too: a model rebuilt from its typed properties loses fields such as `caller`.

Enums have two correct comparisons:

```csharp
x.Value() == Enum.Member
x.Raw() == "wire_value"
```

`ToString()` is never the right tool, because it returns JSON with the quotes included. For a value the SDK does not know, `Value()` is an undefined member that cannot be re-serialized.

Once a public entry point has checked its arguments, values the signature declares non-nullable need no further check.